**List Service Account Workspace Members (Claude API)**

List Service Account Workspace Members is a Claude API endpoint that returns the service accounts belonging to one workspace. It is a GET request:

```
GET /v1/organizations/workspaces/{workspace_id}/service_accounts
```

The only path parameter is `workspace_id`, a string that holds the ID of the workspace to inspect. Callers authenticate with an OAuth access token that has the `org:admin` scope, because the endpoint does not accept Admin API keys.